**Q: Half my cold emails could be a customer or could be someone selling to me. I'm guessing the Small Business plugin errs toward "customer" when it can't tell?**

That guess is right. The inbox-manager skill in Anthropic's Small Business plugin separates the two by whose need the message describes. A real inquiry describes the sender's own problem and asks whether the owner can help; it goes to the `speed-to-lead` skill for qualifying. A sales pitch describes the sender's product; pitches are handled and never surfaced to the owner. When a message is genuinely ambiguous, the skill treats it as an inquiry, reasoning that the cost of one wasted qualification is far below the cost of one missed customer.